**Q: I'm new to this. My team keeps its content in Sanity. Is there a way to work with it from inside Claude instead of switching back and forth?**

Yes. The Claude marketplace lists a connector called Sanity, and its stated purpose is to "Create, query, and manage structured content in Sanity" directly from Claude. Those three verbs match tools that the connector gives Claude: `create_documents_from_json` and `create_documents_from_markdown` for creating, `query_documents` and `get_document` for querying, and tools such as `publish_documents` and `patch_document_from_json` for managing what already exists. The marketplace page for the connector has an "Add to Claude" link.